An internal dashboard for a game studio treats every 404 as "this record is gone" and drops it. One morning the collector starts with an empty key variable, and even the call that lists recent activity comes back as a 404, though that call names no record at all.

In Anthropic's Compliance API, a request without an accepted credential gets a 404 with type `not_found_error` and the bare message `Not found`. That status, type and message are identical to the response for a path that does not exist. They do not vary with the resource ID, and list endpoints such as `GET /v1/compliance/activities` return the same body. (The organization settings and Security posture endpoints are exceptions that answer with 401.)

The collector should handle a bare `Not found` as a credential or path problem, separately from a 404 whose message names a resource.